"Can I just charge the clinics from my own login?" asks the founder of a veterinary appointment-notes tool. Every clinic has agreed to cover its own Claude usage, and he has been testing from his personal account in the company's Claude organization.

Linked billing, a beta feature of Claude Platform on the Claude API, lets customers pay for a product's Claude usage through their own Claude organization, and it assigns the billing to a service account. A service account is a non-human account in your Claude organization, and your back end calls the Claude API as that account. You pick one service account as the operator of your OAuth app, which is the product's registration in the Claude Console. That operator service account is the only account able to bill linked customers, so the founder's login can't, and neither can another service account. Setup requires the Admin role.